**`--shutdown-drain-sec 70` and an 85-second stop timeout**

`--shutdown-drain-sec` is a flag of the Claude Code self-hosted runner orchestrator, the process that runs `spawn-runner` hooks to start on-demand runners. After `SIGTERM`, it gives running hooks that many seconds to finish. At default settings, use `--shutdown-drain-sec 70` and give the process supervisor a stop timeout of 85 seconds: `terminationGracePeriodSeconds: 85` on Kubernetes or `TimeoutStopSec=85` under systemd. The flag requires Claude Code v2.1.299 or later, and self-hosted environments are in public beta on Team and Enterprise plans.

```bash
claude self-hosted-runner orchestrator \
  --environment-secret-file /etc/claude/environment-secret \
  --hooks-dir /etc/claude/hooks \
  --shutdown-drain-sec 70
```